**The reply field of a comment in Claude Slides and Claude Design**

The reply field receives focus when you open a comment on a deck or a design. With comment mode on, press Tab until you reach the comment's marker, the item on the artifact named with its author. Press Return or Space (Enter or Space on Windows) to open it. Type your answer and press Return to send it. Escape closes the comment and puts focus back on the marker, and a further Escape leaves comment mode.